To indicate which project a pull request concerns, a contributor to anthropics/claude-quickstarts picks from three named projects and one remaining option. The choices are Computer Use Demo, Customer Support Agent, Financial Data Analyst and N/A. Someone changing the financial data project, for instance, would tick this line:

```markdown
- [ ] Financial Data Analyst
```

All four checkboxes appear under the heading Quickstart in the repository's pull request template, `.github/pull_request_template.md`.